The Microsoft 365 plugin for Claude lists seven tools on its marketplace page:

```
sharepoint_search
sharepoint_folder_search
outlook_email_search
outlook_calendar_search
find_meeting_availability
chat_message_search
read_resource
```

Two of the names begin with `sharepoint_` and two with `outlook_`. The remaining three are `find_meeting_availability`, `chat_message_search`, and `read_resource`. The plugin gives Claude users access to SharePoint, OneDrive, Outlook, and Teams.